**Pre-upload resizing plus `oversized_image`: a pair of safeguards**

Pre-upload resizing and the `transformations` field work together to keep Claude's pixel coordinates lined up with your image. The first is the most reliable approach: you scale the image to the size Claude would process, so returned boxes and points need no conversion. The second is an optional field on an image block in a Claude Messages request. It raises an error if your pipeline later stops producing the right sizes.

```json
{
  "type": "image",
  "source": { "type": "base64", "media_type": "image/png", "data": "..." },
  "transformations": { "oversized_image": "error" }
}
```